`kubectl create secret generic tunnel-connect` stores the connect token of a Claude Enterprise MCP tunnel, the token that a tunnel client connects with, under the key `connect-token`. Run it in a dedicated namespace from bash or zsh, and paste the token when prompted. Success prints `secret/tunnel-connect created`. If your install has a name other than `mcp-tunnel`, use it as the namespace.

```bash
kubectl create namespace mcp-tunnel
(
  printf 'Connect token: '; read -rs TOKEN; echo
  [ -n "$TOKEN" ] && printf %s "$TOKEN" |
    kubectl -n mcp-tunnel create secret generic tunnel-connect \
      --from-file=connect-token=/dev/stdin
)
```